Lena, an instructional designer at a community college, has inherited an introductory statistics course with far too many topics, no clear order, and goals such as "appreciate data" that nobody can test. Asking a chatbot to "fix the syllabus" produced a longer list and little else.

Her three problems match one outcome of "AI Fluency for educators," a Claude Academy course. It teaches participants to apply the 4Ds of the AI Fluency Framework (Delegation, Description, Discernment, and Diligence) to course design in three ways: identifying the essential course content, mapping the learning journey, and articulating measurable learning objectives. For Lena, that means using the framework to decide which statistics topics must stay, to lay out the path students follow through them, and to replace "appreciate data" with objectives that can be measured.